**Reading an agent back doesn't confirm an MCP tool setting**

Seeing a per-tool setting in an agent's saved definition is no evidence that it governs an MCP tool. The Claude Managed Agents beta on Amazon Bedrock displays the setting even if its name is wrong, while the intended tool runs on the toolset-wide defaults. The reliable check is to compare the name with the Amazon Bedrock AgentCore Gateway's tool list, which holds names such as `tickets___search_tickets`. Only an exact match makes the `configs` entry apply in place of the toolset's `default_config`.